**If I copy the Zoom plugin's `CameraControlManager` sample for the Meeting SDK, what happens when somebody asks to steer my camera?**

The request is approved automatically. Incoming requests to control the local camera arrive in `onCameraControlRequestReceived`, a callback of the `IMeetingVideoCtrlEvent` interface that passes the user ID, the request type and a handler. Whenever the type is `CameraControlRequestType_RequestControl`, the example calls `pHandler->Approve()` with no further check:

```cpp
void onCameraControlRequestReceived(unsigned int userId,
                                    CameraControlRequestType requestType,
                                    ICameraControlRequestHandler* pHandler) override {
    if (requestType == CameraControlRequestType_RequestControl) {
        pHandler->Approve();
    }
}
```

The same handler also offers `pHandler->Decline()`, which the plugin's Windows Meeting SDK guide shows as the alternative to approving.